The compose-outreach skill belongs to the Common Room plugin, a partner-built plugin in Anthropic's knowledge-work-plugins GitHub repository that connects Claude to Common Room's MCP server. Among the skill's reference files is `outreach-formats-guide.md`, titled "Outreach Formats — Guidelines and Examples". It sets guidelines for three channels: email, call scripts and LinkedIn messages. Each channel has its own structure and length limits, and the guide adds a tone table and a list of things to avoid that applies to all three.